**New admin here. I was told to "touch" the sessions so their files don't expire when we bring a paused agent back. What does that mean, and when do I do it?**

It means resetting each session's idle time. On a self-hosted Claude Managed Agents server, you do that as an administrator by sending an update session request that contains no changes. Send one to every session that is idle or `paused`.

Timing matters for a paused agent. Wait until the agent's status has gone from `pausing` to `paused`, then send the requests just before you unpause. The reason is that idle time can keep counting during a pause, and a session past its idle limit can lose its `/workspace` volume soon after the agent is unpaused.